**Changing Claude's instructions while a session is running**

Suppose a user flips an agent into read-only mode, or edits its configuration, partway through a Claude Agent SDK session. The new instructions should travel through the conversation, and two routes exist. One is to include them in the next user message the app sends. The other is to return them as `additionalContext` from a `UserPromptSubmit` or `PostToolUse` hook callback. The option to leave alone is `systemPrompt` (`system_prompt` in Python), since Claude Code keeps using the recorded prompt by default until the session is compacted.